Priya runs a two-person team building a travel-booking agent. It works in demos, but she has no routine for finding out what it does wrong and confirming that a change actually helped. She wants one repeatable cycle instead of scattered guesses.

MLflow Skills, a plugin listed in the Claude marketplace, is built around that kind of cycle. It supplies skills for tracing, evaluating and improving AI agents with MLflow, an open-source observability and evaluation platform. The loop it supports has five stages: instrument → trace → evaluate → iterate → validate. For Priya, that means adding tracing to her agent's code, looking at the traces, evaluating the agent, making changes and then validating them. The plugin needs MLflow 3.8+, so she checks her version first.